**My agent chains a dozen tool calls before it answers. On Claude Opus 4, does it lose its train of thought each time I return an output?**

No. Claude Opus 4, on platforms that still serve it, strips thinking from earlier turns by default, but a `tool_result` user message doesn't end the turn in progress. The thinking blocks you send back stay in context through all twelve calls, where they use the context window and are billed as input.

Removal happens when you send a user message that isn't a tool result, such as the next instruction after the answer. All earlier thinking blocks then go, and the prompt cache misses from the first of them. Claude Haiku 4.5, Claude Sonnet 4.5, Claude Opus 4.1, and Claude Sonnet 4 follow the same rule.